**Remove Workspace From Service Account and archived workspaces**

Remove Workspace From Service Account, the endpoint of the Claude API's beta organization API that removes a service account from a workspace, returns HTTP 400 when the workspace named in `DELETE /v1/organizations/service_accounts/{service_account_id}/workspaces/{workspace_id}` is archived. This differs from the case of a membership that was already removed, which the endpoint answers with 200 because removal is idempotent.